**Tracing a connection back to its document**

"Which report said these two teams worked together?" a project manager asks, and the developer who built the graph from Claude's extractions cannot answer, because he stored only names and arrows.

The Claude Cookbook knowledge graph guide keeps provenance in its NetworkX graph, written in Python. Each node stores `type`, `description`, `source_docs` (the deduplicated list of documents mentioning it) and `mentions` (a count). Each edge stores `predicate` and `source_doc`:

```python
if src and tgt and src != tgt:
    G.add_edge(src, tgt, predicate=r["predicate"], source_doc=r["source_doc"])

for n in G.nodes:
    G.nodes[n]["source_docs"] = sorted(set(G.nodes[n]["source_docs"]))
```

Here `G` is the `nx.MultiDiGraph()`, `r` is one extracted relation, and `src` and `tgt` are its endpoints looked up in the alias map. The condition adds an edge only when both endpoints resolved to canonical names and the two names differ, so unresolved endpoints and self-links are skipped.